The `type` of a skill reference in Managed Agents on Claude Platform determines what its `skill_id` holds. With `type: "custom"`, `skill_id` is a skill ID from the Skills API. With `type: "anthropic"`, `skill_id` is a skill name. This TypeScript SDK call attaches one of each to an agent definition:

```ts
const agent = await client.beta.agents.create(
  {
    name: "Financial Agent",
    model: "claude-opus-5-6",
    system: "You are a financial analysis agent.",
    skills: [
      { type: "anthropic", skill_id: "xlsx" },
      { type: "custom", skill_id: "skill_abc123", version: "latest" },
    ],
  }
);
```

Other Anthropic skill names include `"docx"`, `"pptx"` and `"pdf"`.